**root-cause-capa: the six categories that stay internal**

The root-cause-capa skill in Anthropic's Claude for Manufacturing plugin lists, in its redaction reference, six categories of content in an internal 8D problem-solving report that must not go to a customer. They are cost, other customers, internal process detail, supplier identity, personnel, and other findings. The last category means unrelated NCRs (nonconformance reports) that surfaced during the history search.